**Uploaded my brand files, and the design system Claude drafted is tiny. Did something break?**

Nothing broke. With Upload brand files, the option that builds a Claude design system from logos, fonts, guidelines and similar files, the first draft is small on purpose. Claude then asks whether that's enough or whether you'd like it taken further. It's also designed to ask you before filling in any value that your files don't show. Finished decks and product screenshots give Claude more material than a guidelines PDF alone, so they're worth including. Design systems are in beta on Pro, Max, Ultra, Team and Enterprise plans, and the Free plan doesn't have them.